Dana runs IT for a mid-sized architecture firm that has just signed up for Claude Enterprise. Her spreadsheet of staff has a column headed "who can do what" with nothing in it yet, and she is tempted to make up her own tiers.

Claude Enterprise already defines four member permission levels: Primary Owner, Owner, Admin, and User. Each member's role sets that person's baseline permissions, and Dana invites members, removes them and manages their roles from the admin console. Her column therefore needs one of those four values per person.

If she later wants the drafting team to have different features from the finance team, that is a separate mechanism. On Enterprise plans, custom roles assigned to groups control feature access group by group, while the four standard roles set each member's baseline.